A blank summary, a summary that runs past 1,024 characters and a summary with XML tags in it all break the validation rules for an Agent Skill. The text in question is pre-loaded into Claude's system prompt at startup as part of the Skill's metadata, so it is present before Claude opens any of the Skill's files. It lives in the YAML frontmatter of `SKILL.md`, in the required field called `description`.